Adding a permission to an Entra app after admin consent was granted calls for a re-grant. For example, an admin who registers their own app for the Claude Office add-in, grants consent, and later adds the delegated Microsoft Graph permission `Calendars.Read` must click *Grant admin consent* once more. Skipping that re-grant, or never clicking the button in the first place, is what the claude-for-msft-365-install plugin's Entra app guide identifies as the cause of the consent-required error `AADSTS65001`.